A podcast network has Claude summarize episode transcripts in bulk throughout the quarter. To save effort, the developer stores only the ID of each bulk job and intends to fetch all the summaries when the quarterly report is due.

That plan runs into the retention window of the Message Batches API, which processes Messages API requests asynchronously. Results are available for 29 days after the batch is created. The clock starts at creation, so time spent processing counts against the window. A batch created in the first week of the quarter is past its 29 days long before the report.

The fix is to copy the output into the network's own database soon after each batch ends. In the Java SDK, the developer reads it with `client.messages().batches().resultsStreaming(batch.id())` and saves each summary under its `customId()`.